Pro, Max and Ultra are the plans on which users can try having Claude Code subscribe to events from Model Context Protocol (MCP) servers. Taking part is a choice, because the feature is opt-in and still in beta. The Claude changelog named these three plans on December 15, 2026, in its entry announcing MCP events in Claude Code.